A consultancy's admin wants to lift a project team's shared Claude cap during a deadline week, and he is about to type $0 to switch it off. That would do the opposite.

His Claude Enterprise organization uses a pooled group budget (beta), one monthly amount that a group shares. "Edit limits," in the group's row menu in Organization settings > Usage, offers different outcomes:

- Setting the pooled budget to $0 freezes the group, and members can no longer spend from this pooled budget.
- Selecting "Paused" keeps the amount but doesn't enforce it until "Set amount" is selected again.
- Selecting "No pooled budget" removes the pool.

Removing the group's spend limit also removes its pooled budget.

For the deadline week, "Paused" fits, because the amount is kept. He selects "Set amount" afterward to enforce it again.